# Worked example: one paused script, from tool call to final output

Programmatic tool calling lets Claude call your tools from a script that runs in the code execution container. It requires the code execution tool at version `code_execution_20260120` or later. This example follows a single database lookup on the Claude API with a supported model such as `claude-opus-5`.

**Step 1: the script calls your tool.** The response carries a `tool_use` block, and its `caller` field marks the call as programmatic:

```json
{
  "type": "tool_use",
  "id": "toolu_01",
  "name": "query_database",
  "input": { "sql": "<sql>" },
  "caller": {
    "type": "code_execution_20260120",
    "tool_id": "srvtoolu_xyz789"
  }
}
```

For rate limiting, this call is treated like any regular tool call. If the script looped and ran 20 queries, all 20 would count toward the limits, one by one.

**Step 2: your application answers.** The call is now pending, so the `user` message may hold `tool_result` blocks and nothing else:

```json
{
  "role": "user",
  "content": [
    {
      "type": "tool_result",
      "tool_use_id": "toolu_01",
      "content": "[{\"customer_id\": \"C1\", \"revenue\": 45000}]"
    }
  ]
}
```

Appending `{"type": "text", "text": "What should I do next?"}` to that `content` array would make the message invalid, and placing it last does not help. A reply to a regular client-side tool call is different, because text may follow the results there.

**Step 3: the script finishes.** The rows went to the running code, and they are not counted as input or output tokens. Token usage covers two things from this exchange: the final code execution result and Claude's response. The feature itself is priced the same way as code execution.